**Status of the Claude API's Tunnels API**

The Tunnels API, part of the Claude API, is in research preview. Two conditions follow from that status. First, requests to it, such as `POST /v1/tunnels/{tunnel_id}/reveal_token` for revealing a tunnel's connector token, require this beta header:

```
anthropic-beta: mcp-tunnels-2026-06-22
```

Second, the Tunnels API may change without a deprecation period, so code built on it cannot count on a transition phase before a change takes effect.